A sales manager at a design-tool company listens to call recordings and hears her reps go quiet whenever a prospect praises a rival or mentions its lower price. She wants ready wording for those moments.

The battlecard defined by the competitive-brief skill in Anthropic's marketing plugin, a one-page competitor reference for sales and marketing teams, includes an Objection Handling table. It pairs what the prospect says with a template response:

| If the prospect says... | Respond with... |
|---|---|
| "[Competitor] does X too" | "Here is how our approach differs..." |
| "[Competitor] is cheaper" | "Here is what that price difference gets you..." |
| "I've heard good things about [Competitor]" | "They are strong at X. Where we differ is..." |

The manager would insert the rival's name and finish each response with her product's details. The third response acknowledges the competitor's strength first and then states the difference.